A script that runs fine in Claude Desktop can still fail when Claude Code uses it in the terminal. For this reason, administrators of Claude Desktop third-party (3P) organizations must install their scripts for terminal use before they start managing Claude Code from the Enterprise Admin Console. The requirement applies to two console fields, where the organization uses them: the **OTLP headers helper script**, found on the **Telemetry & updates** page, and the **Helper script**, found on the **Connection** page.